Claude Code reads what a plugin depends on from more than the plugin's own `.claude-plugin/plugin.json`. A marketplace maintainer can state, where the marketplace lists `deploy-kit`, that it needs `audit-logger` from `your-shared-marketplace`. Because that dependency crosses marketplaces, the example also allowlists the target. The declaration sits in the `dependencies` array of the plugin's marketplace entry, under `plugins` in `marketplace.json`:

```json
"allowCrossMarketplaceDependenciesOn": ["your-shared-marketplace"],
"plugins": [
  {
    "name": "deploy-kit",
    "source": "./deploy-kit",
    "dependencies": [
      { "name": "audit-logger", "marketplace": "your-shared-marketplace" }
    ]
  }
]
```